**Decision guide: does the Coupler.io plugin for Claude match a team's needs?**

Three checks help a team decide whether to add the Coupler.io plugin to Claude.

**Where does the data connection come from?** The plugin connects Claude to the user's Coupler.io data flows, and those flows are how business data becomes available for analysis within Claude. A team that has Coupler.io data flows has the thing that the plugin connects to.

**What kind of data needs analyzing?** The plugin covers multi-channel marketing, financial, sales, e-commerce and other business data. It supports queries on marketing, sales and finance metrics from hundreds of sources. A question about marketing results across several channels, or about sales and finance metrics, falls inside that scope.

**Which platforms hold the raw data?** The plugin's Claude marketplace listing names Google Ads, Facebook, HubSpot and Salesforce as examples of platforms whose raw data it fetches and transforms. A team that advertises on Google Ads and keeps records in Salesforce is using two of the named examples. The listing claims that the result is actionable intelligence, meant for smarter, faster decision-making with accurate, up-to-date business information.

A team that adds the plugin gets four tools in Claude, which are the named operations that the plugin provides:

- `get-data`
- `get-schema`
- `list-dataflows`
- `get-dataflow`

Two of the four, `list-dataflows` and `get-dataflow`, carry the data flow in their names.